An organization that routes Claude Code's processes through a mandatory launcher with `CLAUDE_CODE_PROCESS_WRAPPER` still has the chat panel of the Claude Code VS Code extension starting unwrapped. Including the panel takes configuration on the VS Code side, in user settings or remote settings. The value can be the path of the launcher itself, or of a script that supplies the arguments the launcher needs. Administrators should expect side effects, among them a change to the permission mode a session starts in. The VS Code setting to use is `claudeProcessWrapper`.